**Q: How do we define success for an AI pilot, and when?**

Do it before launch. Anthropic's Enterprise AI Transformation Guide advises establishing concrete success metrics that stakeholders understand and accept before any pilot starts. According to the guide, these metrics typically span four dimensions. Adoption covers how many users engage with AI tools and how frequently. Efficiency documents time saved and productivity improvements. Quality checks that AI outputs meet organizational standards. Satisfaction captures user experience and identifies areas needing improvement.